`new_str` is the optional field of `str_replace`, the text-replacement command in the Claude API memory tool. The command carries `path` for the file, `old_str` for the text to find, and `new_str` for its replacement. Leaving `new_str` out means that `old_str` is deleted and nothing takes its place.

```json
{
  "command": "str_replace",
  "path": "/memories/preferences.txt",
  "old_str": "Favorite color: blue",
  "new_str": "Favorite color: green"
}
```

Your application performs the edit. The recommended success result is `The memory file has been edited.`, followed by a snippet of the edited file with line numbers.